The FINNY connector for Claude, which lets FINNY users work with their account in plain language, provides seven tools:

- `get_campaign_performance`
- `get_help_article`
- `get_upload_status`
- `list_campaigns`
- `preview_prospect_upload`
- `search_help_center`
- `upload_prospects`

By name, two of them concern campaigns, three concern uploads and two concern help content.